**Our platform team has spent ages setting up identity and governance in Azure. If we use Claude through Microsoft Foundry, do we have to build all that again somewhere else?**

You don't, if you use the "hosted on Azure" option of Claude in Microsoft Foundry. With it, Claude runs in your Azure environment with the authentication, billing and governance controls that your teams already use. Anthropic describes Claude in Microsoft Foundry as Azure-native, meaning that it works with your existing Azure identity, networking and governance controls. Although the model runs in your Azure environment, Anthropic operates the inference and is the data processor.